**Which config holds the field you want: `web_fetch` or `web_search`?**

An agent returned by Claude Managed Agents (`POST /v1/agents`, beta header `managed-agents-2026-04-01`) can list two web tools in the `configs` array of its `agent_toolset_20260401` entry. Their configuration objects overlap, and this guide shows which one to read.

| You are looking for | `web_fetch` | `web_search` |
|---|---|---|
| `type`, `name`, `enabled`, `permission_policy` | yes | yes |
| `allowed_domains` (optional array of strings) | yes | yes |
| `blocked_domains` (optional array of strings) | yes | yes |
| `url_sources` (object or null) | yes | no |
| `max_content_tokens` (optional int32 or null) | yes | no |
| `user_location` (optional, or null) | no | yes |

**To find an entry,** match on either `type` or `name`. Both hold the tool's name, a rule that applies equally to `write`, `glob`, `grep` and the other per-tool configs.

**To see domain lists,** read both entries. Each tool carries its own optional `allowed_domains` and `blocked_domains`.

**To learn where fetchable URLs may come from,** read `url_sources` on `web_fetch`. It names the sources that contribute URLs the tool may fetch. A response uses the object form whenever the field has a value, and uses null when it was never set. Null is the open case, in which all sources are allowed.

**To see a location setting,** read `user_location` on `web_search`. Its value is a `BetaManagedAgentsUserLocation` or null, and the field may be left out altogether.